**What `offline_access` does in Claude Platform OAuth**

`offline_access` is the Claude Platform OAuth (beta) scope that gives an app a refresh token in addition to its access token. On a billing connection, which lets the app bill a customer's Claude organization for Claude API requests, it is sent only together with `billing:attribution`, so the `scope` value is `billing:attribution offline_access`. The token endpoint includes the `refresh_token` field in its response only if the customer approved `offline_access`.